# Build log: a dependency-upgrade agent on Claude Managed Agents

**Step 1, the job.** Upgrade one library in our service repository, run the tests, and deliver a pull request.

**Step 2, the repository.** Mounted it as a `github_repository` resource. The mount is filesystem-only, so it lets the agent edit files but offers no way to open a PR. Added the GitHub MCP server. The sequence is now: edit in the mount, push the branch with `bash`, then call the MCP tool `create_pull_request`.

**Step 3, networking.** Set the environment (the sandbox config) to `limited`. Turned on `allow_package_managers: true` because the upgrade installs packages, and `allow_mcp_servers: true` because the agent declares the GitHub MCP server. Any other named host would go in `allowed_hosts`.

**Step 4, credentials.** The mount got its `authorization_token`. The GitHub MCP server got a vault credential through `vaults.credentials.create()`. The third kind, an `environment_variable` credential for an API key, wasn't needed, since this job calls no keyed API.

**Step 5, pre-run check.** Asked three questions. Can the agent reach every external host under `limited`? Is everything the job mentions mounted? Can "done" be checked? The second turned up a gap: the job refers to a fixtures file that lives outside the repository. Uploaded it through the Files API and attached it as `{type: "file", file_id, mount_path}`, which mounts read-only.

**Step 6, kickoff.** A pull request is one deliverable, so the session starts with `user.define_outcome` and a rubric: the library version is raised, the test suite passes, and the PR is open. The harness grades against those criteria and keeps iterating until the rubric passes.